Organization instructions, the organization-wide custom instructions for Claude, are available to Owners and Primary Owners on Team and Enterprise plans. A person needs at least the Owner role to configure them. The same restriction covers visibility: only Owners and above can view the instructions or edit them, even though Claude applies them to everyone in the organization in chat, Claude Cowork, and Claude Code.